**Using Claude's feedback analysis to pitch a roadmap item**

*Leadership glazes over when I show summary stats. I have a product requirements document (PRD) to write and a roadmap pitch to make. What in the workbook helps with that?*

Two parts of a feedback analysis workbook created by Claude suit this job. The quote repository collects the most representative, compelling quotes for each theme, which gives you the user's voice for a leadership pitch or a PRD, where summary statistics alone don't persuade. The feature request tracker helps you group related asks, estimate their impact and build a case for why something deserves prioritization. It serves the opposite argument as well, when you need to explain why a request shouldn't be prioritized.